# Direct messages to Claude Tag from members without a Claude account

Claude Tag is Claude working inside a Slack workspace that is paired to a Claude organization. A full member of that workspace who has never connected a Claude account can use Claude in a one-to-one DM for a limited time, and the organization's usage balance pays for it. This holds while the restriction toggle is off, direct messages are allowed and Claude is on for the workspace. A Slack guest's DMs don't bill to the organization.

## Whose identity the session uses

Such a DM runs as Claude's own identity, as a channel session does. It reaches the same bundles (admin-defined sets of credentials, domain entries, repository grants and plugins) as a channel the member creates in that workspace. Personal connectors are absent, because the member has no Claude account.

## Three limits per member

| Limit | Amount |
| :- | :- |
| Time | 7 days from the first DM billed to the organization |
| Spend | $50 of usage, or the **Default spend limit** when that is lower |
| Sessions | 50 sessions |

Reaching any one of them ends the organization-paid DMs for that member. The limits cover one-to-one DMs and don't apply in group DMs.

Claude evaluates the limits as each message arrives, so work already under way can finish past a limit. The member's next DM receives a prompt to connect a Claude account. After connecting, their DMs run on that account and bill to their own seat.

## Where the spend is counted

This usage counts toward the organization's spend limit. The per-channel breakdown on the Claude Tag usage page lists only channels, so the usage doesn't appear there.